**Decision guide: does zero data retention apply to your use of Claude Code?**

Whether Claude Code runs under zero data retention (ZDR) depends on the kind of account behind it. Three cases are distinct. "Legacy ZDR" below means the Claude API arrangement in which Anthropic does not store prompts or responses at rest after returning a response, apart from what is needed to comply with law or combat misuse.

**You use API keys from a Commercial organization.** Legacy ZDR applies, provided the organization has the arrangement. A Commercial organization is one governed by Anthropic's Commercial Terms of Service, which is different from a consumer Claude account. One category of data is carved out: when metrics logging is turned on in Claude Code, productivity data such as usage statistics is exempt and may be retained.

**You use Claude Code on Claude Enterprise.** Legacy ZDR does not apply, but a separate ZDR offering exists for this case. Only qualified accounts on Claude Enterprise can get it, and Anthropic has to enable it separately. It is described at https://code.claude.com/docs/en/zero-data-retention, which concerns Claude Enterprise organizations only. This offering is the single exception to a wider rule, namely that the Claude Teams and Claude Enterprise product interfaces are not ZDR-eligible.

**You use Claude Code on a Free, Pro, Max or Ultra plan.** These are consumer products, and Legacy ZDR excludes them. The exclusion holds for Claude Code just as it does for Claude's web, desktop and mobile apps on those plans.

Your contract terms and your Anthropic account representative have the most current eligibility information.